A consultancy has just acquired a smaller firm. The original staff handle mail and scheduling with Google's tools, while the newcomers use Microsoft's. The head of product asks how each group would link its inbox and calendar to a product management assistant.

Anthropic's product-management plugin, part of the knowledge-work-plugins repository, treats these as two connector categories. For `~~calendar`, it includes a Google Calendar server. For `~~email`, it includes a Gmail server. Microsoft 365 is listed as the other option in both cases. Each placeholder means whichever tool the user connects in that category.

The original staff match the two included servers. The newcomers would connect Microsoft 365 for both categories instead. This is possible because the plugin describes workflows by category, and any MCP server, meaning a connector to an outside tool, works within its category.